**A longer name than the author expected**

Priya is packaging her security-checking helper for Claude Code into a plugin called `my-plugin`. In her own project she kept such files in subfolders and the folder never mattered, so she expects the same here and places the file at `agents/review/security.md`.

Plugins treat folders differently. The helper is a plugin subagent, available wherever the plugin is enabled. Claude Code does scan a plugin's `agents/` directory recursively, so the file is found. But a subfolder there becomes part of the scoped identifier, the name under which the subagent is registered. Priya's file registers as:

```text
my-plugin:review:security
```

In project scope (`.claude/agents/`) and user scope (`~/.claude/agents/`), subfolders don't enter the name. In a plugin, Priya's folder layout shows up in the identifier her users see.